Diego runs an open-source charting library. His automatic review works on pull requests from teammates, but when a volunteer sends one from their own copy of the repository, no review appears, even though the volunteer's username is on the workflow's list of authors to review.

The volunteer's copy is a fork, and Claude Code Action skips pull requests from forks unless the `allow_fork_prs` input is set to `true`. Matching the author condition gets the job started, but the action still skips the pull request while that input is unset.

If Diego decides that pull requests from forks should be handled, he adds the input to the step's `with:` block:

```yaml
- uses: anthropics/claude-code-action@v1
  with:
    prompt: |
      Please provide a thorough review of this pull request.
    allow_fork_prs: true
    anthropic_api_key: ${{ secrets.ANTHROPIC_API_KEY }}
```